Claude Opus 4.5 moves through three lifecycle events, each with a fixed date:

| Event | Date |
| :---- | :---- |
| Released | November 24, 2025 |
| Deprecated | November 23, 2026 |
| Retires | January 22, 2027 |

Deprecation came one day short of a year after release. A deprecated Claude model remains functional but is no longer recommended, and for Claude Opus 4.5 that stage leads to the January 2027 retirement.